**Sending a choice back to the person using Claude**

A staff member asks Claude for a meeting room on January 1, and the booking fails because the office is shut for the holiday. The knowledge of which alternative day suits the meeting sits with the staff member alone. The tool's reply should therefore direct Claude to ask: "The office is closed on January 1. Ask the staff member to choose another day." That is the pattern for an MCP (Model Context Protocol) tool failure in which the person has to decide how to resolve it.